An engineer at a publishing company has to sketch a system that answers questions from long contracts and tax filings, and he wants an example of how a large firm assembled one. Anthropic's case study on Thomson Reuters describes three pieces.

First, with Claude, Thomson Reuters built a comprehensive Retrieval-Augmented Generation (RAG) architecture for tax and legal analysis. RAG means that relevant material is retrieved and supplied to the model as it writes an answer. Second, the company processes complex contracts and tax documents by deploying on AWS Global Cloud Infrastructure, which the case study describes as secure, extensive, and reliable. Third, Thomson Reuters maintains rigorous accuracy through expert validation. For his sketch, the Thomson Reuters pattern is retrieval for the analysis, AWS infrastructure for document processing, and experts for checking accuracy.